# Checklist: collecting debug output for Claude Code launch failures

Two Claude Code failures involve launching a program: Claude Code relaunching itself, and Claude Code opening Claude Desktop. For both, a debug log supplies more detail.

**Self-restarts that fail repeatedly**

Claude Code restarts itself in cases such as a renderer switch with `/tui`. When these restarts end again and again in `Claude Code couldn't restart`:

- [ ] Start the session from your shell with `claude --debug-file claude-debug.log`.
- [ ] Trigger the restart from that same session.
- [ ] If it fails, open `claude-debug.log` in the directory where you started.
- [ ] Copy the `Failed to relaunch:` line, which carries the operating system's error, into your problem report.

**`Couldn't open Claude Desktop`**

- [ ] Try the basic fix first: open Claude Desktop by hand, then rerun `/desktop` or `claude --desktop`.
- [ ] On macOS or Windows, turn on debug logging to see the failed command's complete error output. Within a session, run `/debug` and then `/desktop`. In the shell, use `claude --desktop --debug-file <path>`.
- [ ] Check the debug log after the retry.

**Reading the version from the wording**

The Desktop error's text shows roughly which Claude Code version produced it:

| Text | Version |
| :- | :- |
| `Failed to open Claude Desktop. Please try opening it manually.` (didn't say what failed) | Before v2.1.275 |
| Ends with `Open Claude Desktop and run /desktop again.` | Before v2.1.285 |